# How to write custom instructions for Claude Tag

Custom instructions are the standing guidance that Claude Tag (Claude in Slack) reads in every session of a scope, meaning all of Slack, one workspace or one channel. Two routes lead to the field.

## From admin settings

Owners can use this route for any scope. Claude Tag admins can write instructions for workspaces and channels.

1. Go to `claude.ai/admin-settings/claude-tag` and open the **Channels** tab under **Claude's access**.
2. Open the **Slack** page, a workspace's page or a channel's page.
3. Find the field on the **General** tab. It is labeled **Slack instructions**, **Workspace instructions** or **Channel instructions**, matching the page.
4. Type the text, then save from the bar that appears under the field. Nothing is saved as you type.

## From Slack

Channel members and channel managers can write instructions for the channel scope without going through admin settings.

1. Find any Claude reply in the channel.
2. Select the **Configure** link in the reply's footer.
3. Edit the channel's instructions on the Configure page.

Both routes write the same channel instructions. An edit made on the Configure page appears in admin settings, and an edit made in admin settings appears on the Configure page.

## Check who else can edit

By default, the Configure route is open to anyone in the channel who also belongs to your Claude organization. The **Channel member edits** setting governs this and can restrict members from making changes. It sits under **Channels** on the **Advanced** tab of the **Slack** page, and in the same place on every workspace's and channel's page.